Whether Claude Code can show its "this session isn't eligible" message depends partly on the account's plan. The message concerns auto mode, where a classifier checks actions before they run, and the change that stops charging for classifier requests. It appears when Claude Code falls back to its own classifier requests. Four plans never display it: Pro, Max, Ultra, and Team.